Two architecture studios are exploring a joint bid, and both will share ideas. The confidentiality document one studio sends binds only the other. The recipient's in-house counsel suspects the form does not fit the talks.

The first screening check in triage-nda, a skill in the Legal plugin of Anthropic's knowledge-work-plugins repository, examines agreement structure in three parts. It identifies the type of non-disclosure agreement (NDA) as mutual, unilateral (disclosing party) or unilateral (receiving party). It then asks whether that type is appropriate for the business relationship, giving mutual for exploratory discussions and unilateral for one-way disclosures as examples. Finally, it confirms that the NDA is a standalone agreement and not a confidentiality section embedded in a larger commercial agreement.

For these studios the talks are exploratory, which the skill's example pairs with a mutual NDA, so the one-sided form is a mismatch to raise.